An agent can feel permanently active even though it works only in short periods separated by long stretches asleep. The reason is repetition without an end point: every individual run, meaning a single period of work, is brief, but the cycle of runs continues indefinitely. The phrase "always on" therefore describes the user experience, and the agent is not actually running all the time. This explanation comes from William Hu's guide "Building always-on agents."